Breaking changes in Claude Haiku 5.5, measured against Claude Haiku 4.5, number five. Manual extended thinking, set with `budget_tokens`, returns an error. The sampling parameters `temperature`, `top_p`, and `top_k` can return an error. Assistant message prefill returns an error. The `computer_20250124` tool returns an error. Changing earlier turns of a conversation invalidates its thinking blocks. Each item on the list calls for a code change in any Claude API integration that relies on the older behavior.